# How the model picker is filled in Claude Desktop on 3P with an LLM gateway

Claude Desktop on third-party (3P) can send its model requests to an LLM gateway that an organization hosts, such as LiteLLM, Portkey, or an in-house proxy. The models that users see in the picker come from one of two places: the gateway itself, or a list that the administrator writes.

**Discovery.** While the `inferenceModels` setting is unset, the app calls the gateway's `GET /v1/models` endpoint and builds the picker from the response. Not everything in the response appears: the app keeps only the models whose IDs are recognizably Claude.

**An explicit list.** Setting `inferenceModels` replaces discovery with the administrator's own entries. Each entry has to use the ID that the gateway expects. On a gateway with a LiteLLM-style routing prefix, that might be `bedrock/us.anthropic.claude-opus-5`.

`GET /v1/models` is an optional endpoint, and the explicit list is the answer for a gateway that lacks it. In that case every entry should carry the full model ID that the gateway accepts. With a list made entirely of full IDs, the app does not call `/v1/models`, with one exception: the call is still made if `modelDiscoveryEnabled` is `true`.

A tier alias is a short name for a Claude tier, such as `sonnet`. A bare one cannot be resolved without discovery, so a single such entry in `inferenceModels` is enough to keep discovery on. An administrator who wants the app to stop calling `/v1/models` therefore replaces each bare alias with a full ID.